**File copying after it's enabled: two follow-ups**

File copying, which moves files in and out of Kubernetes sandboxes for the preview Files API of self-hosted Claude Managed Agents, comes with two lasting rules. It doesn't reach sessions that already have a sandbox, so using it means starting a new session. It also ties every future upgrade to an image build: `cma-filesync`, the copying container's image, must be built again from the new release's archive, or sandbox pods can't start.